**If I list `xcode-tools` in `allowedMcpConfigFlagServers`, does Claude Code verify that the server really comes from Xcode?**

It doesn't. For this managed setting, which lets named MCP servers through the `--mcp-config` flag while `disableSideloadFlags` is on, Claude Code compares only the server's name. A user could start any other server with `--mcp-config`, call it `xcode-tools`, and have it load.

To control which servers can really run, list their commands or URLs in a managed allowlist. In `allowedMcpServers`, that means `serverCommand` entries, which match the command and its arguments exactly, and `serverUrl` entries, which are URL patterns. Deploy `allowManagedMcpServersOnly` alongside it in managed settings so users can't add entries. `allowedMcpConfigFlagServers` requires Claude Code v2.1.359 or later.